**Lecture notes: following one streamed Claude API response with thinking from start to finish**

**Before the request leaves.** The application sets the `thinking` field. That is not the whole configuration: display defaults and the limits that apply with thinking belong to it as well, and both deserve a look before the first call is made.

**While the response streams.** Thinking and redacted thinking blocks stream in a defined way, so a client can be written against a specification and need not guess from samples. Two further elements belong to how these blocks work, namely summaries and signatures. A client author should read what Anthropic specifies for each before deciding what to show and what to store.

**If progress updates arrive.** Progress updates are blocks too. Their position in the response is defined, and so is their streaming behavior. Not every model writes them, which means their absence may simply reflect the model in use. The client should work with them and without them.

**When the response ends.** Some responses stop early. Anthropic includes the handling of such responses in its rules for progress updates, so a client that displays updates needs a path for an early stop as well as for a normal finish.

**On the next request.** The life of a thinking or redacted thinking block may continue after it has been received. There is a defined way of sending these blocks back to the Claude API, and an application that continues the conversation follows it.

**Discussion question.** A chat client shows progress updates and continues conversations across turns. For each of the five stages above, name the piece of the client that must follow the rule: request builder, stream reader, interface or history code.